**Switching a runner back to the self-hosted Agent Proxy**

Switching back from direct registration takes two actions on a Claude Code self-hosted runner. Remove whichever setting you used, such as the `--no-agent-proxy-session-tokens` flag, `SELF_HOSTED_RUNNER_NO_AGENT_PROXY_SESSION_TOKENS`, or `SELF_HOSTED_RUNNER_SKIP_AGENT_PROXY_CHECK`, and then replace the runner. The replacement registers through the self-hosted Agent Proxy. The old runner keeps its tokens that also work without the proxy until it exits.